# Four mistaken assumptions about MCP tunnel stacks

MCP tunnels on Claude Platform, a research preview, carry requests from Anthropic through cloudflared and a proxy you run to your upstream MCP server. The beliefs below each lead to wasted debugging time.

**"If curl can't speak HTTPS to the proxy, TLS is broken."** Running `curl https://<proxy>:8080` produces `wrong version number` on a healthy stack. Port 8080 accepts plaintext WebSocket, and the TLS session lives inside the WebSocket stream. A meaningful test goes through a Managed Agent or the Messages API.

**"Saving `config.yaml` applies the change."** The proxy needs a restart: `docker compose restart mcp-proxy` on Compose, or `helm upgrade` on Helm. Skip it and the proxy may log `no route for host`. The same line appears when `tunnel_domain` is not exactly the domain assigned to the tunnel, so compare that value with the tunnel detail page and restart after correcting it.

**"Every tunnel we created is selectable."** The agent MCP server picker applies two filters. The tunnel has to be in the same workspace as the session, and it needs one or more active certificates. When a tunnel is absent, register a CA certificate for it, or open the session in the workspace where the tunnel was made.

**"Helm cleans up after a failed install."** The setup component, which authenticates to the Tunnels API, runs as a pre-install hook Job, and Helm does not manage hook resources. After a failure, remove the release and the Job before trying again:

```bash
helm uninstall mcp-tunnel -n mcp-tunnel
kubectl -n mcp-tunnel delete job mcp-tunnel-setup
```